Worried that a working model might treat half a plan as complete, a developer of a website-localization agent starts writing code to inject a warning whenever advice gets cut short. The agent uses the advisor tool (beta, type `advisor_20260301`) on the Claude Messages API, in which an executor model consults a higher-intelligence advisor model.

The API already handles this. When advice is truncated, it adds a notice to the end of the advice text that names the configured cap:

```text
[Advisor output truncated at max_tokens=2048.]
```

The executor thus receives the notice in its own context. If the advisor returns a plaintext `advisor_result`, the client application can read the marker too. The marker is added only when the advisor tool definition sets `max_tokens`. For detection across both result variants, including `advisor_redacted_result`, the client can check for `stop_reason: "max_tokens"`.